The what-do-i-owe component is part of Meeting Memory by Grain, a plugin in the Claude marketplace, and it recovers open commitments from Grain meetings. Its listing describes the result as a ledger with three parts: what the user owes, what others owe the user, and unowned loose ends. It is meant for questions such as those about the user's action items or promises.